SendEvents is the operation that carries client input into a session in the Claude Managed Agents beta. Its endpoint is `POST /v1/sessions/{session_id}/events`, and the input travels as events: a user message is an event, and so is a tool result. The SDK method is `client.beta.sessions.events.send` in Python and TypeScript and `client.Beta.Sessions.Events.Send` in Go. The SDK sets the required `anthropic-beta: managed-agents-2026-04-01` header automatically, while direct HTTP requests must include it themselves.